**How does a Claude API call know which workspace it belongs to? I don't see where I'd set it.**

That depends on the scope of your Developer API key, which is either one workspace or the whole organization. A workspace-scoped key is already bound to its workspace and can access resources only there. An organization-scoped key isn't bound to one, so you choose the workspace by sending a workspace ID header on each request. Workspace IDs begin with `wrkspc_`. The default workspace has an ID of that form too, and for a key scoped to the default workspace, the key's `scope` field carries that ID.